`stopped` is reached in stages when a self-hosted Claude Managed Agents work item (beta) is stopped the default way. The stop call first sets the item to `stopping`. On its next lease heartbeat the worker notices the change, cancels the tool calls that the session has in flight, and confirms the shutdown. Only after that confirmation does the item's state become `stopped`. A Python SDK worker can't cancel synchronous `@beta_tool` tools and waits up to 150 seconds in total for them.